A startup making a subtitle-cleanup service routes jobs to different Claude models: `claude-haiku-5-5` for some files and `claude-opus-5-6` for others. The backend developer has begun drafting a list of models that cannot edit files, expecting to need a fallback path for them.

No such list is required. The text editor tool, the Anthropic-defined tool that lets Claude view, create and edit text files, is available on every model through the Messages API, at the `/v1/messages` endpoint. The developer supplies it in the request's `tools` array:

```json
{
  "type": "text_editor_20250728",
  "name": "str_replace_based_edit_tool"
}
```

Two details still depend on the model. The tool version should match the model being used, and the extra input tokens for `text_editor_20250728` differ: 974 on Claude 4.7 and later models and Claude Mythos Preview, and 745 on Claude 4.6 and earlier models.